**Can every Console organization submit connectors for review?**

*Q: I've assumed that anyone with the right roles can submit a connector for the Continue with Claude dialog box straight from the Claude Console. Do organization-level settings matter at all?*

A: They do. A Claude Console organization that has a data setting such as zero data retention, HIPAA readiness, or a customer-managed encryption key can't submit connectors for review in the Console. This limit applies to sign-up from your connector, the Sign in with Claude beta feature that offers **Continue with Claude** to people who add your connector. Holding the required roles (Admin in the Console organization, plus a claude.ai role that manages the listing) doesn't lift it. An organization with one of these data settings contacts Anthropic support instead.